Before a single real participant met Wondr Health's AI coach, Wonda, the company's team had tested it with 700+ questions. Clinical and coaching staff did this across six user personas, all constructed with realistic simulated metadata, and they needed no help from engineers to do so. The tool that gave them this direct access was a Next.js testing console on Vercel.